A data engineer wants one runner machine to execute only his own account's sessions, and he hopes the same setting will stop colleagues from sending work to the environment at all. He operates Claude Code self-hosted environments, a public beta on Team and Enterprise plans that runs cloud sessions on runners inside the company's network.

The runner flag `--lock-to-account` covers the first wish: it bounds which account's sessions a given host executes. It doesn't cover the second, because it doesn't narrow who can dispatch into the environment. Any member of the Anthropic organization can still dispatch a session to any of its environments, since dispatch has no per-environment access control. He should use the flag to limit what that host runs, without treating it as a gate on the environment.